Over-engineering an AI agent adds cost without adding proportional value, and knowing the common architecture patterns helps a team avoid it by keeping technical complexity in line with what the business requires. One design does not fit every job: routine customer support queries and multi-domain research over complex datasets call for fundamentally different systems. This reasoning comes from the "Common architecture patterns" chapter of "Building effective AI agents," a guide by Anthropic, which ties success to picking the right models, technologies and architectural approach.